In code review at a wedding-planning app, a teammate proposes a scheduled task. It mints a fresh key at the monitoring vendor, tells Anthropic to use it when sending Claude traces, and then revokes the old key. The task authenticates with a Console Admin API key.

That design breaks trace delivery. The secret lives in the headers of a Claude API telemetry destination, the record that tells the API where to send OpenTelemetry spans and how to authenticate. For changes to destinations, the API always refuses a Console Admin API key, and by default it refuses other API keys as well. After a refusal, the destination still holds the old credentials, so its deliveries fail as soon as the observability platform revokes them.

The fix is to have the rotation task send an `org:admin` token for a service account with the admin role instead of any API key.